At a travel booking company, engineers add a new skill folder almost weekly: refunds, seat changes, baggage rules. Half the time they forget to list it in the support agent's file, and the agent never receives it.

A glob (a wildcard path) solves this in `ant apply`, the CLI command that manages Claude API resources from files and needs version 1.30.0 or later. Placed under `skills`, the pattern references each skill it matches:

```markdown
---
name: Travel support
model: claude-opus-5-6
skills:
  - ../skills/*
---

You help travelers change their bookings.
```

A skill here is a directory with a `SKILL.md` at its root. Other matches are skipped, so a README sitting in `skills/` does no harm. An empty result is treated differently: when a path or glob matches nothing, `ant apply` reports an error.